People using Claude Desktop on third-party, abbreviated 3P, can make designs and slide decks with Claude through two features that have reached general availability there. Their names are Design and Slides. Anthropic announced the pair together in its Claude changelog as generally available for Claude Desktop on 3P.